Heating technicians carry an app in which one Claude model sizes equipment and consults another on unusual buildings. The plan was to upgrade the working model to Claude Fable 5.2 and leave the consultant on Claude Mythos 5.1, but requests now fail.

This setup uses the advisor tool, which is in beta. The working model is the executor, the consulted model is the advisor, and the advisor must be at least as capable as the executor. A Claude Fable 5.2 or Claude Mythos 5.2 executor therefore accepts only Claude Fable 5.2 or Claude Mythos 5.2 as its advisor. Any other choice, including Claude Mythos 5.1 and Claude Fable 5.1, returns a 400 `invalid_request_error`.

The fix is setting `model` in the advisor tool definition to `claude-fable-5-2` or `claude-mythos-5-2`. Because that edits `tools`, it belongs in new conversations.